**Q: I work on nuclear morphology. I thought Owkin's tool in Claude only counted cells. Is there anything on nucleus size or shape?**

Yes, counting is only one group of features. Owkin's Pathology Explorer, which Claude reaches through the Owkin connector, also supplies three measurements of the nucleus for every cell type it covers (lymphocytes, neutrophils, plasmocytes, fibroblasts, eosinophils and cancer cells):

- `mean_area_{cell_type}`: average nuclear area
- `mean_circularity_{cell_type}`: average nuclear circularity
- `mean_perimeter_{cell_type}`: average nuclear perimeter

The placeholder `{cell_type}` is filled with the type you are studying. All three are slide-level features: each one is an average over the nuclei of that cell type in the H&E slides.